**One of our end customers has a restriction on their Claude user profile. Could their requests get blocked even though we send them through a cloud provider rather than the Claude API?**

Yes, they could. Amazon Bedrock and Claude Models on Google Cloud (Google managed) can each refuse requests for a user profile with an open restriction or ban, so plan for refusals on requests that carry this customer's user profile ID. Where you created the profile affects how easily you can see the cause. Both platforms let you create user profiles in an organization on the Claude API or on Claude Platform on AWS, but profiles on Claude Platform on AWS don't always report restrictions or bans.